Mobile phone plans look different from one carrier to the next, so a plan-comparison startup wants two browsers side by side. Its developer declares the browsing capability twice, labels the copies "carrier_a" and "carrier_b", and tries to force a screenshot as the first action.

All of that conflicts with how the browser use tool is declared on the Claude API. A request holds a single toolset entry, and the entry has no `name`:

```json
{ "type": "browser_toolset_20260801" }
```

A second browser entry, a `name` on the entry, or any other tool called `browser` returns `invalid_request_error`. So does a `tool_choice` of type `tool` that names `browser` or a member such as `screenshot`.

The developer should keep one entry and remove that forced choice. Working with several carriers remains possible inside the one toolset, whose members include `new_tab`, `switch_tab`, `close_tab`, and `list_tabs`.